Before wiring up his team's chat service, Tomás wants to see on his laptop what Claude sends back. He is building a two-way Claude Code channel, an MCP server that pushes messages into a session and gives Claude a reply tool. Channels are in research preview, and Team and Enterprise organizations must explicitly enable them.

The two-way TypeScript example for Bun solves this with Server-Sent Events (SSE), a stream of text events over HTTP. Its `send()` function writes each reply to whoever is listening on `GET /events`:

```ts
const listeners = new Set<(chunk: string) => void>()
function send(text: string) {
  const chunk = text.split('\n').map(l => `data: ${l}\n`).join('') + '\n'
  for (const emit of listeners) emit(chunk)
}
```

The route returns its stream with these headers:

```ts
return new Response(stream, {
  headers: { 'Content-Type': 'text/event-stream', 'Cache-Control': 'no-cache' },
})
```

Running `curl -N localhost:8788/events` shows replies live. Once Tomás builds the real bridge, it will POST each reply to his chat platform instead.